**Two evaluations for one RAG pipeline**

Retrieval augmented generation (RAG) answers a question in two steps: it fetches relevant chunks of text from a knowledge base, and a model then writes an answer from them. The Claude Cookbook guide "Retrieval augmented generation", published on July 2, 2024 and written in Python, scores these steps with two separate functions.

The first, `evaluate_retrieval`, looks only at what was fetched. It reports precision, recall, F1 and Mean Reciprocal Rank (MRR). The second, `evaluate_end_to_end`, asks whether the finished answer is correct.

Both accept the code under test as an argument. `evaluate_retrieval(retrieval_function, evaluation_data, db)` runs the supplied retriever once per evaluation item:

```python
retrieved_chunks, _ = retrieval_function(item["question"], db)
```

Any retrieval method with that shape is therefore scored by identical logic. `evaluate_end_to_end(answer_query_function, db, eval_data)` follows the same pattern. It produces an answer with `answer_query_function(query, db)`, and Claude Sonnet 5.5, acting as an LLM judge, compares that answer with `item["correct_answer"]`. The function returns an accuracy, meaning correct answers over total questions, and a list holding one true or false value per question.

A third helper puts several methods on one chart:

```python
def plot_performance(results_folder="evaluation/json_results", include_methods=None, colors=None):
```

It reads every `.json` file in the results folder. Files that are not valid JSON, or that lack a `name` field, are skipped with a warning. Passing a list as `include_methods` keeps only the results whose `name` appears in that list.